**Zoom RTMS in the Zoom plugin**

Zoom RTMS, short for Realtime Media Streams, gives an application WebSocket-based access to live meeting media. The "Real-Time Media Streams" use-case page in the Zoom plugin (`partner-built/zoom-plugin` in Anthropic's knowledge-work-plugins GitHub repository) lists the available media as audio, video, transcripts, chat and screen share. It names four uses: real-time AI processing, transcription, analysis and recording. The page puts one point in bold, which is that RTMS does this without meeting bots.